In Genspark's Super Agent, Claude runs the agent loop, as described in Anthropic's Genspark customer story. At each step of a task, Claude decides which of the 150+ available tools to call next, when to gather more information, when to backtrack, and when to summarize and return a result. For the most demanding planning problems, Genspark fans out to multiple frontier models in parallel and uses Claude to reconcile their plans into one.